HTTP requests, error handling, business logic and the selection and formatting of markdown or JSON fields recur across the tools of an MCP server. Each should live in shared code: an API client for the requests, utility functions for the errors, composable functions for the logic, and common helpers for formatting and other cross-tool operations. This is the composability and reusability requirement in the Node/TypeScript guide of Anthropic's mcp-builder skill, written for projects that already depend on `@modelcontextprotocol/sdk` v1.